**Medium-confidence color findings from Claude Opus 5.5**

Claude Opus 5.5 can give a color finding only medium confidence in a visual asset audit when it estimates the color from tone and has no printed hex value to read. Such items need a human look. An apparent off-brand color may be a JPG compression shift, and a color that is absent from the brand guide may be an approved regional variant. In Claude Cowork audits, items like these appear in a short "less certain" block.